**Effort is supported on Claude Models on Google Cloud (Anthropic managed), so setting it per message must be just as settled?**

They carry different labels. Effort is available on Claude Models on Google Cloud (Anthropic managed) without a beta label, but per-message effort is in beta. Thinking splits in a similar way. Adaptive thinking, extended thinking, interleaved thinking, preserved thinking, and turning off thinking have no beta label, while progress updates and thinking titles are in beta. Task budgets are beta too. Availability on the offering doesn't tell you which models support a given option. For that, check the **Availability** section on the page for the effort or thinking feature you want.